# Decision Guide: Which Get Session Request Fits Your Platform

Get Session is the beta endpoint that returns one Managed Agents session by ID. The curl request for it depends on where you access Claude. The Claude API, Claude Platform on AWS and Google Cloud (Anthropic managed) differ in host, path and authentication. The example requests for all three share two headers: `anthropic-version: 2026-10-21` and `anthropic-beta: managed-agents-2026-04-01`.

**If you hold an Anthropic API key**, call `api.anthropic.com` and send the key as a bearer token:

```bash
curl https://api.anthropic.com/v1/sessions/$SESSION_ID \
    -H 'anthropic-version: 2026-10-21' \
    -H 'anthropic-beta: managed-agents-2026-04-01' \
    -H "Authorization: Bearer $ANTHROPIC_API_KEY"
```

**If you use Claude Platform on AWS**, call the regional host, sign the request with SigV4 using your AWS credentials, and name the workspace in a header:

```bash
curl https://aws-external-anthropic.$AWS_REGION.api.aws/v1/sessions/$SESSION_ID \
    -H 'anthropic-version: 2026-10-21' \
    -H 'anthropic-beta: managed-agents-2026-04-01' \
    --aws-sigv4 "aws:amz:$AWS_REGION:aws-external-anthropic" \
    --user "$AWS_ACCESS_KEY_ID:$AWS_SECRET_ACCESS_KEY" \
    -H "x-amz-security-token: $AWS_SESSION_TOKEN" \
    -H "anthropic-workspace-id: $ANTHROPIC_AWS_WORKSPACE_ID"
```

**If you use Google Cloud (Anthropic managed)**, put the project and the workspace ID into the URL and take the bearer token from `gcloud`:

```bash
curl https://claude.googleapis.com/v1/projects/$ANTHROPIC_GOOGLE_CLOUD_PROJECT/locations/global/workspaces/$ANTHROPIC_GOOGLE_CLOUD_WORKSPACE_ID/invoke/v1/sessions/$SESSION_ID \
    -H 'anthropic-version: 2026-10-21' \
    -H 'anthropic-beta: managed-agents-2026-04-01' \
    -H "Authorization: Bearer $(gcloud auth application-default print-access-token)"
```

The placement of the workspace is the easiest difference to mix up. AWS receives it in the `anthropic-workspace-id` header, Google Cloud receives it as a path segment after `workspaces/`, and the Claude API example does not name one. The location also differs: the AWS host contains your region, while the Google Cloud path uses `locations/global`. Every URL ends in the same `/v1/sessions/$SESSION_ID` suffix.